# Decision Guide: Claude Code and Your GitHub Hosting

The right way to connect Claude Code to GitHub depends on where the repositories live and where Claude should run.

**Are the repositories on a GitHub instance that you manage yourself?**
Use Claude Code's GitHub Enterprise Server (GHES) support, available for Team and Enterprise plans. It exists so that organizations can use Claude Code with a self-managed instance instead of github.com. An Owner connects the instance one time. Developers can then run cloud sessions through `claude --cloud` or claude.ai/code and get automated code reviews, with no configuration for each repository.

**Are they on GitHub Enterprise Cloud with data residency?**
To run cloud sessions there, have an Owner follow the same GHES admin setup and enter the enterprise's hostname, such as `acme.ghe.com`.

**Are they on github.com?**
GHES support is not the path for these repositories. Claude Code's cloud sessions and Code Review for github.com apply instead.

**Should Claude run in your own CI infrastructure?**
Choose Claude Code GitHub Actions. They are supported on GHES, but plan to set up the workflow manually, since `/install-github-app` is limited to github.com.

**Were you planning to reach a GHES instance through the GitHub MCP server?**
Rule that option out. The GitHub MCP server does not work with GHES instances and is not supported for Claude Code with GHES.